**`stream.startVideo()` and the local view in React**

`stream.startVideo()` is the first call in the effect that shows the local user's video in the Zoom plugin's React example for the Zoom Video SDK (anthropics/knowledge-work-plugins). After awaiting it, the effect reads the user's ID from `getCurrentUserInfo()` on the client, attaches that user's video at `VideoQuality.Video_360P`, and appends the returned element to the video container. The component also renders a Leave button that calls `client.leave()`.

```typescript
await stream.startVideo();
const currentUser = client!.getCurrentUserInfo();
const element = await stream.attachVideo(currentUser.userId, VideoQuality.Video_360P);
videoContainerRef.current?.appendChild(element);
```